To find out which organization an Admin API credential on Claude Platform belongs to, ask the API for the organization info. The answer is a small JSON object:

```json
{
  "id": "12345678-1234-5678-1234-567812345678",
  "type": "organization",
  "name": "Organization Name"
}
```

With the Python SDK, one call with no arguments fetches it, and the ID and name are attributes of the result:

```python
client = anthropic.Anthropic()
organization = client.organization.retrieve()
print(organization.id, organization.name)
```

The endpoint behind this call is `/v1/organizations/me`.